Step 3's two-adversarial-reviewers-per-file pass was skipped in Run 1 of the Claude Code Migration Kit for budget reasons, leaving only the implementer, in-loop tsc and parity checks. The run notes say a production run must not take this shortcut. The cross-file type conflict that reviewers would have caught landed in the compile step instead, which is cheap with tsc (seconds) but expensive in a cargo-class target. The notes call this the run's strongest evidence that the review stage earns its cost.